Over 25 partner agents and products were available on Anthropic's marketplace for Claude partners as of November 4, 2026. Anthropic gave that count when it announced a batch of new listings for securing code and systems, for development infrastructure, for marketing and creative work, and for productivity. The catalog that holds these partner offerings is called Claude Marketplace.